**Q: What does a user's message look like when I list thread events for Claude Managed Agents on Amazon Bedrock? I'm sketching out my data model.**

The sample 200 response for the beta List Session Thread Events endpoint includes this `user.message` event:

```json
{
  "id": "sevt_011CZkZGPp1iBcp4kaQSihUm",
  "content": [{"text": "Summarize claim 2291.", "type": "text"}],
  "sent_by": {
    "arn": "arn:aws:iam::111122223333:role/ExampleRole",
    "role_id": "AROAEXAMPLEID",
    "type": "role_actor"
  },
  "type": "user.message",
  "processed_at": "2026-03-15T10:00:00Z"
}
```

Five top-level fields appear. The `id` starts with `sevt_`. The message body is in `content`, which is an array of blocks and not a bare string; here it holds one text block. `sent_by` is an object describing the sender, `type` names the kind of event, and `processed_at` is a timestamp. This is one example event, so don't treat it as the schema for every event type.